Imagine a Java service that copies name and value pairs from its own callers straight onto outgoing Claude API requests as extra headers. With the Anthropic Java SDK, that design is a security risk. A caller's value could replace one that the client sets, and a name that is already on the builder could be sent with both the earlier value and the new one. The methods that behave this way are the `putAdditional` family, including `putAdditionalHeader()`, `putAdditionalQueryParam()` and `putAdditionalBodyProperty()`, so restrict their arguments to data you trust.